**Which Windows optional feature do I need on for Claude Desktop's Cowork? PowerShell one-liner appreciated.**

Turn on **Virtual Machine Platform** (feature name `VirtualMachinePlatform`) on every device before you roll out Claude Desktop for Claude for Government. Cowork, the agentic workspace in Claude Desktop, runs shell commands in a virtual machine that needs this feature, and Advanced file analysis in Chat uses that same virtual machine. One way to enable it is from an elevated PowerShell session:

```powershell
Enable-WindowsOptionalFeature -Online -FeatureName VirtualMachinePlatform -All -NoRestart
```

Schedule a restart afterward. The feature takes effect only once the device has rebooted, so running the command alone doesn't finish the job.